**Q: What does "Claude on Google Cloud" on Claude Academy actually teach? Just Vertex setup?**

Vertex AI setup is a single lesson in the first module. The Claude Academy course "Claude on Google Cloud" has eight topic modules, in this order:

1. Accessing Claude with the API
2. Prompt evaluation
3. Prompt engineering techniques
4. Tool use with Claude
5. Retrieval Augmented Generation
6. Features of Claude
7. Model Context Protocol
8. Agents and workflows

The course starts with making requests to Claude through Google Cloud's Vertex AI, moves through testing and improving prompts, and then reaches tools, retrieval, MCP and agents. A final assessment follows the eighth module.